**Q: `service_account` is blank on a "gcp" token exchange event. Bug?**

Not necessarily. In the Compliance API (`GET /v1/compliance/activities`), a `ccr_agent_proxy_anthropic_oidc_token_exchanged` activity records the Claude Code agent proxy swapping a minted identity token for short-lived credentials in your own cloud. For the "gcp" target, `service_account` gives the Google Cloud service account that the federated token was exchanged into, e.g. "example@example-project.iam.gserviceaccount.com".

The field is empty in two cases: when the federated token was used directly, and when the target is something other than "gcp". A blank value on an event whose `target` is "gcp" corresponds to the first case.